`group_by[]=actor`, `actor_ids[]`, and `exclude_deleted_users` are the Analytics API's member parameters, and none of them works with a tenant usage key, the beta Claude for Government key that reads usage and estimated cost across organizations. Sending any of the three with that key returns a 400 error. Figures by member are available only through an organization's key.